**`bytes` header values**

`bytes` used as a header value raises an error in version 1 of the Anthropic Python SDK. The type annotations never permitted it, yet `0.x` releases accepted such values at runtime, so code may depend on it without anyone noticing. Calling `.decode()` on the value before passing it fixes the call.

```python
# Before (worked despite the type error)
client.messages.create(..., extra_headers={"X-Signature": signature_bytes})

# After
client.messages.create(..., extra_headers={"X-Signature": signature_bytes.decode()})
```